**Can I just point the Computer Toolset Quickstart at my own desktop to try it out?**

Don't. Anthropic's README in anthropics/claude-quickstarts warns that what is on the screen steers what the model (by default `claude-sonnet-5-5`) does next, and that a focused terminal runs whatever it types. Use a throwaway desktop inside a sandbox.

The VNC server also runs without a password, so keep it on localhost with the `-localhost` flag. From a container, publish its port to the host's loopback only:

```bash
-p 127.0.0.1:5900:5900
```

Before aiming the quickstart at anything else, read "Running a computer toolset safely" in the Anthropic SDK's tool helper docs, which exist for both Python and TypeScript.